A request to retrieve a Plugin by ID from the Claude Plugins API can go out with no beta header at all, as long as it includes `anthropic-version`. The beta header that may be dropped is `anthropic-beta: ce-plugins-2026-09-01`, which is still accepted when present. This rule applies to Get Plugin, `GET /v1/organizations/plugins/{plugin_id}`, an endpoint open to Claude Enterprise organizations that do not have HIPAA readiness enabled.